An adjunct supervising a consumer clinic wants students to write client letters themselves, but he is happy to have file memos produced quickly. One setting for every document would not suit him.

In a practice-area guide for the legal-clinic plugin (anthropics/claude-for-legal repository), the pedagogy posture, meaning how much the skill does versus the student, can be set per document type. The `/legal-clinic:build-guide` skill captures a default, `pedagogy_posture_default: assist | guide | teach`, plus three overrides: `pedagogy_posture_client_letter`, `pedagogy_posture_memo` and `pedagogy_posture_draft`. His guide could say:

```
pedagogy_posture_default: guide
pedagogy_posture_client_letter: teach
pedagogy_posture_memo: assist
```

With teach, students draft and receive Socratic feedback. With assist, the skill produces the document and students edit it. If he names a document type the skills don't currently have, the skill tells Claude to record the intended posture in a `pedagogy_posture_other:` block with a note, so future skills can read it.